**Non-interactive sessions continue interrupted responses**

Non-interactive Claude Code sessions, meaning `-p` runs, SDK sessions and cloud sessions, were improved in version 2.1.246 on August 25, 2026. If a response broke off mid-stream because of a server error, a lost connection or a stall, the session continued that response automatically. Earlier, the same interruption ended the session's response with an error.